During a database migration rehearsal, an infrastructure team wants different approval rules for its agent's tool calls, for this one conversation only. Nightly jobs use the same agent and should keep their rules.

Claude Managed Agents allows a permission policy, the setting that governs whether tool calls are permitted, to be changed on an existing session. The session must be `idle`, so a running one is interrupted first. The developer passes a full replacement `agent.tools` array to `sessions.update()` in the Python SDK:

```python
client.beta.sessions.update(
    session.id,
    agent={
        "tools": [
            {
                "type": "agent_toolset_20260401",
                "default_config": {"permission_policy": {"type": "auto"}},
                "configs": [
                    {"name": "web_fetch", "enabled": False},
                    {"name": "web_search", "enabled": False},
                ],
            },
        ],
    },
)
```

This is a session-local override. It creates no agent version and does not propagate back to the agent object. The array must list every tool the session keeps, with the toolset's `configs` and each custom tool's `permission_policy` intact, or the policy reverts to `always_allow` and web tools return.